**What an app supplies to enter a Zoom Video SDK session**

Entering a session with the Zoom Video SDK for Web takes a Video SDK JWT from the server, passed as `signature`, and a session name, passed as `topic`. The two are linked: the name has to equal the token's `tpc` value. A display name goes in `userName`, while a session `password` is optional. The video-sdk skill of the partner-built Zoom plugin in Anthropic's knowledge-work-plugins repository documents these as the arguments of `client.join()`, and its example omits the password.

```javascript
await client.join(topic, signature, userName);
```